**One of our linked orgs is HIPAA-ready. Does a single ZDR acceptance reach it?**

*We have four organizations linked in Anthropic's Verification Portal, and I was told that one click covers everything.*

One acceptance is right, but it doesn't reach that organization. For linked organizations, you accept the Platform Zero Data Retention (ZDR) terms once, in an organization that's on the Claude API. That acceptance covers each linked organization that meets two conditions: it isn't HIPAA-ready, and it's set to **Customer use**. Your HIPAA-ready organization fails the first condition. Check the other three against the second, since any that isn't set to **Customer use** is left out as well. For an organization on a cloud platform, ask your account team to check that setting.